Volunteers at an animal shelter type rough notes into a PHP admin panel, and the site's maintainer wants Claude to turn them into adoption listings, using the shelter's AWS account with traffic routed through US regions.

The Anthropic PHP SDK has a client for Amazon Bedrock's `bedrock-runtime` endpoint. `Anthropic\Bedrock\Client::fromEnvironment()` builds it, and the request uses named arguments, with `maxTokens` in camel case:

```php
<?php

use Anthropic\Bedrock;

$client = Bedrock\Client::fromEnvironment();

$message = $client->messages->create(
    maxTokens: 256,
    messages: [
        ['role' => 'user', 'content' => 'Hello, world']
    ],
    model: 'us.anthropic.claude-opus-4-6-v1',
);
```

The `us.` prefix picks the US regional endpoint (CRIS) for Claude Opus 4.6, and the request has to reach a region that the prefix covers, such as `us-west-2`. Because models numbered 4.6 or lower can return a 400 error on Bedrock under API version `2026-10-21`, the latest SDK's default, he pins an earlier SDK version.